**I passed `period = []` to the Anthropic provider's effective spend limits data source to mean "all periods" and got no rows. Isn't an empty list the same as no filter?**

No. On `anthropic_beta_effective_spend_limits` in the Anthropic Terraform provider, an empty `period` list matches nothing. The `period` argument restricts the report to the limit periods you list, so listing none leaves nothing to report. To get every period, omit the argument entirely. The data source then returns one row per period that each member resolves a spend limit for. To narrow the report, name the periods you want:

```hcl
data "anthropic_beta_effective_spend_limits" "monthly" {
  period = ["monthly"]
}
```